Ravi manages Slack for a logistics company, and Claude, the assistant his dispatch team mentions in channels, has started replying with complaints about a permission it doesn't have. Nobody changed any settings, so he suspects a broken configuration and considers rebuilding everything.

A rebuild is rarely needed. In Claude Tag, which lets people mention `@Claude` in Slack, most Slack app permission errors appear because Claude now needs a permission that wasn't part of the app when the workspace originally approved it. For those errors, a Slack workspace admin such as Ravi re-approves the Claude app from Claude for Slack at `claude.com/claude-for-slack`. Re-approval grants the app's current permission set. The existing settings carry over and nothing else changes, so the dispatch team's setup stays as it was.